"Serve the new certificate", "Check the new CA" and "Revoke the old CA and the setup token" are, in that order, the steps for moving a Claude Enterprise MCP tunnel to a certificate authority (CA) that setup added. The first step gets the proxy onto the new server certificate. The second compares CA fingerprints and tests the tunnel with a tool call. The third has an Owner revoke what is no longer used. A research preview tunnel follows these steps only on release 3.0.0 or later.